**Briefing: what the Binder Gauntlet back-tests cover**

Binder Gauntlet is a skill in Anthropic's anthropics/life-sciences repository for designing and checking de novo miniprotein binders. Its file `backtests.md` takes up two questions that accompany every design panel.

The first concerns the scoring screen: does it recognise proteins known to bind the target and reject proteins that do not? Part 3 of `rubric.md` answers this with four controls, and the first back-test widens the set to marketed antibodies, published de novo binders and format-matched decoys. Twenty-six public sequences were scored against one 115-residue PD-L1 construct (UniProt Q9NZQ7, residues 18–132) by three structure-prediction programs: ESMFold2 in its fast single-sequence configuration, ESMFold2 in its full configuration with the target's alignment, and Protenix with the target's alignment. These ran in accelerated open builds, so another build may shift values in the second decimal.

The second question is whether designs resemble proteins that have been given to patients, judged on the properties a developability group computes first. Miniproteins have no answer key here, so the second back-test supplies a public reference panel of marketed, clinical-stage and research small proteins with their computed descriptor ranges.

Both analyses used the public PD-L1 sample target and open tools, with no design session in the loop. The document asks to be read "as a description of the instrument and a yardstick, not as evidence about any panel."

Every number in it is computed, either as structure-predictor confidence or as a descriptor calculated from sequences and structures, and only for public reference proteins. None is a binding, expression, stability or safety measurement, and no reference protein was assayed for the document. Designs from sessions do not appear in it; results from real runs are kept in `example-run/` and `evals/`.